**I want a guarantee that Claude opens the browser rather than answering directly. Can I pin `tool_choice` to the whole toolset, if not to one action?**

Neither works. With the browser use tool (`browser_toolset_20260801`) on the Claude API, a `tool_choice` of type `tool` can't name `browser`, and it can't name any member tool, such as `navigate` or `read_page`. Both forms are rejected with `invalid_request_error` before Claude runs.

The restriction comes from the kind of tool this is. Browser use is a client toolset, one `tools` entry that bundles many member tools that your application executes, and forcing a named tool this way isn't supported on client toolsets. If your request builder sets that `tool_choice` for the browser, remove it.